Files with the extension `.py` or `.pyi` are the ones covered by Anthropic's Python language server plugin for Claude Code. Those two extensions make up the full list under the "Supported Extensions" heading of the plugin's README. A developer who wants type checking and code intelligence on such files in Claude Code is therefore looking for pyright-lsp, the Pyright-based plugin in `anthropics/claude-plugins-official`.